**Refresh timing of the Usage and Cost Analytics API**

The Usage and Cost Analytics API, a beta Claude Platform API for historical token usage and cost, typically refreshes its data within 4 hours of the underlying usage, though a refresh can take up to 24 hours. The legacy Usage and Cost API runs on another schedule: its usage data typically appears within about 30 minutes, and its cost data is daily. Numbers that the Analytics API has already returned can change later, and no fixed date makes a month's values final.